**Claude writes a little "I'll check that for you" line before calling my tools. I like the idea, but can I shape how it sounds?**

You can. In the Claude Messages API, that line arrives as a `text` block before the `tool_use` block, when `tool_choice` is `auto` (the default once you provide tools, supported on every Claude model). Two levers guide both its style and its content. One is the system prompt, where you describe how Claude should talk about its actions. The other is sample wording, provided as `<examples>` in your prompts.

Treat this as guidance only. Claude might still phrase its explanations in different ways, so your application shouldn't depend on an exact format in that text.